**Pre-flight checklist before attaching a key on Claude Platform**

Run through this list before you attach a customer-managed encryption key (CMEK), which is a key from your own cloud that Anthropic will use to encrypt certain data at rest. Each item corresponds to a requirement or a commitment on Claude Platform.

- [ ] **The person doing the setup is an Organization Admin.** Claude Platform requires that role for CMEK.
- [ ] **The method is chosen.** The Admin API is one available way to add the key and attach it.
- [ ] **This is the key you intend to keep.** Attaching is permanent: removal isn't possible afterward, and neither is replacing the key with another. A throwaway test key is therefore a poor candidate.
- [ ] **Everyone understands the starting line.** Protection begins when the key takes effect and covers only data written after that point. Existing data doesn't come under your key.
- [ ] **The workspace's retention plan fits.** Once a Claude Platform workspace has a key, it must retain data.
- [ ] **Stakeholders know about Access Transparency.** Attaching the key can turn it on, and the scope may be one workspace or your entire organization. Tell the owners of other workspaces if they could be affected.
- [ ] **Nobody will delete the key by accident.** If the key is deleted, Anthropic can't recover the data that it protected.

An unchecked box is a reason to postpone, because the attachment itself can't be taken back later.